A proposal made with Anthropic's Small Business plugin always comes with the offer of an HTML artifact, the styled page that serves as the plugin's default format, whatever the owner's preference says. Word (DOCX) and PDF copies are conditional and get made only if the owner's stored document format preference calls for them. The plugin's `document-format.md` applies this rule to Step 5 of the `proposal-builder` skill.